**Q: Can I monitor Claude Desktop policy gaps centrally instead of collecting logs from each laptop?**

You can, by setting `otlpEndpoint` in Claude Desktop so that events reach your collector. When Claude Desktop 5.1231.0 or later finds that Claude Code's managed settings on a device replace your policy and leave out a limit, the collector receives a `desktop_local_policy_check_failed` event under the `service.name` value `claude-desktop`. Setting `otlpDesktopLogLevel` to `off` stops the event, so check that value if nothing arrives. The absence of events doesn't prove full coverage: the check passes when Claude Code applies at least one of the values Claude Desktop sent. SSH sessions and Code sessions in WSL are checked separately.